**Can a read-only session be made writable again?**

Once a Claude Managed Agents session has been put into the read-only state, there is no way back. The operation that does this is Archive, so it suits a session that should stay readable but needs no more changes. If the goal is instead to have the session gone for good, along with its checkpoints, container and event history, the operation to use is Delete. Check which outcome is wanted before running either one, because archiving is irreversible and deleting is permanent.